**Q: Didn't Anthropic release something that helps you write prompts? What was it called, and when did it come out?**

You're thinking of the Prompt Generator tool, which was introduced on May 10, 2024. Its purpose was to help users create high-quality prompts tailored to specific tasks.

The date and purpose are recorded in the evaluation output of the Claude Cookbook's "Retrieval augmented generation" guide, published July 2, 2024. One of the test questions in that guide's recorded run covered the Prompt Generator. The judge model, Claude 3.5 Sonnet, accepted an answer that gave the May 10, 2024 introduction and described the tool's main function of producing customized, high-quality prompts.